Claude Code has two distinct routes to zero data retention (ZDR):

- **API keys:** use with pay-as-you-go API keys from a Commercial organization is covered when that organization has a Legacy ZDR arrangement for the Claude API.
- **Claude Enterprise:** use through Claude Enterprise is covered by ZDR for Claude Code on Claude Enterprise, once Anthropic has enabled it for the organization.

These are separate offerings. ZDR is enabled per organization, and productivity data may still be retained if metrics logging is enabled in Claude Code.